**What do I actually type in Claude Code to ask the Sentry plugin a question about my errors?**

Type the `/seer` command and follow it with a natural language query, which is a question or request in ordinary words. The Sentry plugin's marketplace listing gives two sample queries, shown here after the command:

```
/seer What are the top errors in the last 24 hours?
```

```
/seer Show me unresolved issues assigned to me.
```

The first asks for the leading errors within a time window, and the second asks for open issues that belong to you. The plugin answers such queries by connecting to your Sentry environment.